**Resumable Messages: full context windows and message threads**

Resumable Messages, a beta on Claude Platform, has two special rules for an unfinished turn that has no usable resumption token. The first concerns a full context window: shorten the conversation and start the turn again. The second concerns message threads: send the full conversation in a new create request, unless the only change is an added `user` message. If the request that adds the `user` message returns `thread_not_found`, send the full conversation in a new create request in that case too.